A snow-removal contractor earns most of his money in winter. After a strong January through March, multiplying those months out to a full year would suggest an income that his quiet summer will never deliver.

This method is straight-line annualizing: year-to-date (YTD) net profit divided by months elapsed, times 12. The tax-season-organizer skill in Anthropic's Small Business plugin notes that it assumes the rest of the year looks like the part already earned, and that for a seasonal business this is simply wrong. The skill tells Claude to ask once whether the year runs evenly. If it does not, Claude uses the owner's own sense of the full year and labels the figure "owner estimate, not projected from YTD." The choice matters because the skill's tax math runs on the full-year number, and the label shows the contractor's accountant where that number came from.